**Q: I'm new to Claude Managed Agents and want to show a running spend figure for each session. Where do I get a money amount instead of token counts?**

Read `list_cost` from the session's `session.usage` events. These events are periodic snapshots that the beta List Events endpoint, `GET /v1/sessions/{session_id}/events`, returns, and `list_cost` sits inside each one's `usage` object. It is a `BetaMonetaryAmount` giving the session's cumulative cost across all turns. The amount is priced at public list rates, so label it as a list-rate figure. Since it is cumulative, display the value from the most recent snapshot instead of summing snapshots. The field is optional, so allow for a snapshot that omits it.